A hotel-rate tracker only needs Claude to look at pages, so its developer tries to switch clicking off. A misspelled action name and a home-made note field in the settings get the whole request to `claude-opus-5` rejected.

Per-member settings of the Claude API's browser use tool live in `configs` on the `browser_toolset_20260801` entry. Each key must be the name of a member, one of the toolset's individual tools, and each value may hold only `enabled` or `defer_loading`:

```json
{
  "type": "browser_toolset_20260801",
  "configs": { "left_click": { "enabled": false } }
}
```

Four mistakes lead to an `invalid_request_error` before Claude runs: a key that isn't a member name, any other field inside a member's value, enabled members with differing `defer_loading` values, and a `configs` that disables everything so that no member remains. Disabling members also lowers the toolset's input-token overhead.